**Case study: how JetBrains divides responsibility for safety with Anthropic**

JetBrains, the maker of IntelliJ IDEA, PyCharm and the Kotlin programming language, serves more than 12.5 million active users and 88 of the Fortune Global 100, according to an interview article Anthropic published on August 13, 2026. In that interview, CTO Vladislav Tankov laid out who handles which part of safety when JetBrains deploys a frontier model such as Claude Fable 5.

**Left to Anthropic: the model.** JetBrains does not set out to create the safest model. Tankov said it expects the red teaming and other work done by Anthropic to be sufficient grounds for believing the model is safe.

**Taken on by JetBrains: the deployment.** This is where Tankov said his company can guarantee safety. Its method is systematic and leaves the model untouched, concentrating on infrastructure and a safety net around the model and the harness.

**Also taken on by JetBrains: its own products' security.** Security ranks among the company's biggest uses of Claude Fable 5. JetBrains applies white-box testing to its products in search of vulnerabilities, and Tankov said, "Claude Fable 5 supports our work rather than blocking." The security team is also preparing for people outside the company to run Claude Fable 5, or models of a similar class, against all JetBrains products. Tankov tied the need for readiness to the customer base, which includes large enterprises in regulated industries.

**Accepted on a condition: data retention.** JetBrains would rather have zero data retention. Tankov conceded that he could see no alternative way for Anthropic to learn what was asked and where a classifier might have erred. He said he is okay with it provided reviews are limited to investigating the most serious flagged cases, and he judged that a fair exchange for access to frontier intelligence.